Computer Use and dictation are the two features that Anthropic set apart when it compared its Linux desktop app with the macOS and Windows versions. Outside those two, someone moving to Ubuntu or Debian can expect chat, Claude Cowork, and Claude Code to behave as on the other platforms. Anthropic stated this on June 30, 2026, for the beta of Claude Desktop on Linux.